# Comparison: Code Review and `/claude-api managed-agents-secure`

The Claude Code 2.1.304 release (October 19, 2026) touched two tools that both check work but examine different things. Code Review reviews pull requests in repositories. The `/claude-api managed-agents-secure` command looks at how a Managed Agents agent is configured.

| | Code Review | `/claude-api managed-agents-secure` |
|---|---|---|
| Subject | Pull requests in repositories | A Managed Agents agent's settings |
| New in 2.1.304 | Review levels and organization-wide coverage | The command itself |
| How it is used | Configured for the organization | Run in Claude Code |

## When the question is about repositories

Two additions apply. Owners were given a choice of Quick, Standard or Deep as the organization's review level, with Standard as the default, and they could assign a separate level to an individual repository. An Owner might keep Standard overall and set Deep for one central service, for example.

The Code Review admin settings also gained an option to review all repositories in a GitHub organization. With it, nobody picks repositories one at a time, and a repository added later is included.

## When the question is about an agent

Run the command in Claude Code:

```
/claude-api managed-agents-secure
```

Its yardstick is Anthropic's published security guide, against which it compares the agent's settings. The comparison makes no changes, so it does not fix anything that it finds.